**Q: I listed my memories with `anthropic_beta_bedrock_memories` and every `content` field came back null. Did I lose my data?**

A `null` there is the default behavior of this data source in the Anthropic Terraform provider. The `view` argument decides whether each memory in the response includes `content`, and it accepts two values, `basic` and `full`. When you leave it out, it defaults to `basic`, which sets `content` to `null`. Set it to `full` to get the text. With `full`, a page of results holds at most 20 items.

```hcl
data "anthropic_beta_bedrock_memories" "with_text" {
  memory_store_id = "memstore_..."
  view            = "full"
}
```